**Authentication conflict warnings in Claude Code**

Authentication conflict warnings are the notices Claude Code gives when an authenticated subscription and an API key in the `ANTHROPIC_API_KEY` environment variable are both present. They occur at two points. During initial setup, if Claude Code detects a key among the environment variables, it asks the user to confirm which authentication method to use. After a successful login, if both credentials are active, it displays a notification about the potential for unexpected API charges.